Each Monday, a paralegal named Grace checks contract end dates, court dockets and regulator announcements by hand. The job is mostly watching for something to change, and she would like it to happen on a schedule.

Claude for Legal, Anthropic's GitHub repository of legal agents, skills and data connectors, includes managed-agent cookbooks for what its README calls "the scheduled, eyes-on-the-feed workflows." It names five: renewal watcher, docket watcher, regulatory feed monitor, diligence grid and launch radar. Grace's three Monday chores line up with the first three. The repository's contents can be deployed through the Claude Managed Agents API behind an organization's own workflow engine. Whatever these workflows produce remains a draft for attorney review, according to the README, and a lawyer takes professional responsibility for anything that goes out.